Volunteers at a food bank type scheduling questions into a PHP intranet page, which wraps each one for a Claude Managed Agents (beta) session. The page's author is upgrading to the PHP SDK version for API version `2026-10-21` and lists the factory calls that pass a fixed label beside the text.

All of them need an edit. Where a required `type` had a single possible value, the property is now a string defaulting to that value, and `with()` no longer takes it:

```php
// Before
ManagedAgentsTextBlock::with(text: 'Hello Claude!', type: Type::TEXT);

// After
ManagedAgentsTextBlock::with(text: 'Hello Claude!');
```

A forgotten named `type:` argument makes PHP throw "Unknown named parameter". Positional calls need a closer read, because each argument that came after `type` moves up by one position. Requests written as arrays are a separate case: they don't change and still need their `'type'`.